**Retrieving call, SMS and message history from Zoom Contact Center**

Voice call logs are retrieved from the Zoom Contact Center API with GET on `/contact_center/voice_calls` (`listVoiceCall`), and SMS logs with GET on `/contact_center/sms` (`listSMS`). Three more GET endpoints return message histories: `/contact_center/email/messages` for email (`getEmailMessageHistory`), `/contact_center/messaging/messages` for message history (`getMessageHistory`) and `/contact_center/work_item/messages` for work items (`getWorkItemMessageHistory`). Together these five endpoints make up the Logs tag in the endpoint inventory that ships with the Zoom plugin for Claude.